Each entry in a rock-collecting field guide has a specimen photo and a description, and a few descriptions are still blank. The app's developer wants to send whole entries to Claude so that answers point back to the right specimen.

Search result content blocks (`search_result`) in the Claude Messages API give that attribution, but they hold text only. Every item in a block's `content` array must have `type` set to `"text"` and a `text` value that is a non-empty string. Images and other media are not supported inside the array. The photos therefore stay out of the block, and blank descriptions need to be written or filtered out first.

```json
{
  "type": "search_result",
  "source": "kb://specimen-obsidian",
  "title": "Obsidian",
  "content": [
    {"type": "text", "text": "Glassy black volcanic rock with curved fracture surfaces."}
  ],
  "citations": {"enabled": true}
}
```